**Q: We're about to set `git.allowed_hostnames` on a self-hosted Claude Managed Agents server that currently stores credentials unencrypted. Any catch?**

There is one: you now need `store.credentials_encryption_key`, the key of 32 random bytes in base64 that encrypts stored credentials in the PostgreSQL database. It is set only through the environment, as `CMA_STORE__CREDENTIALS_ENCRYPTION_KEY`. Having `store.allow_unencrypted_credentials` on doesn't lift the requirement when `git.allowed_hostnames` is set.

Three other situations also require the key despite that flag: running on Docker Compose, storing OAuth credentials without a secret manager, and using a database that has ever had a key. The last one means that you can't return to running without a key afterward. Keep more than one copy, because losing or overwriting your only copy loses the credentials that it encrypted.